**Total beginner with the Zoom Video SDK on Windows here. There are so many docs in the Zoom Claude plugin. What should I read first?**

The `video-sdk/windows` skill in the partner-built Zoom plugin (Anthropic's knowledge-work-plugins repository) lays out a four-step path for newcomers:

1. **SDK Architecture Pattern** (`concepts/sdk-architecture-pattern.md`), a universal 3-step pattern that applies to any feature.
2. **Session Join Pattern** (`examples/session-join-pattern.md`), with complete working code to join a session.
3. **Windows Message Loop** (`troubleshooting/windows-message-loop.md`), which the skill marks as critical because it fixes callbacks not firing.
4. **Video Rendering** (`examples/video-rendering.md`), which shows how to display video with the Canvas API.

Follow them in that order.